**Worked example: permissions for a webhook provisioning script**

A deployment script manages webhooks on Claude Platform on AWS. Each of its calls needs an AWS IAM action from the `aws-external-anthropic` namespace, so the first step is to write out the calls and their actions.

```text
GET    /v1/webhooks                                 ListWebhooks
POST   /v1/webhooks                                 CreateWebhook
GET    /v1/webhooks/{id}                            GetWebhook
POST   /v1/webhooks/{id}                            UpdateWebhook
POST   /v1/webhooks/{id}/regenerate_signing_secret  RotateWebhookSecret
DELETE /v1/webhooks/{id}                            DeleteWebhook
```

**Step one: routine deploys.** The script lists existing webhooks, creates a missing one, reads it back and applies edits. Four actions suffice: `ListWebhooks`, `CreateWebhook`, `GetWebhook` and `UpdateWebhook`. Teardown adds `DeleteWebhook`.

**Step two: a mistaken assumption.** An early draft tried to fetch the signing secret from `GET /v1/webhooks/{id}` on every run. That cannot work, whatever the policy grants. Signing secrets are write-only, and `GetWebhook` returns metadata about the webhook without the secret.

**Step three: rotation.** Regenerating the secret is a POST below `/v1/webhooks/{id}`, but `UpdateWebhook` does not authorize it. The route has its own action, `RotateWebhookSecret`, which the team assigns to a separate rotation job.

**Step four: pausing changes.** During a release the team wants a role with broad access to leave webhooks alone. Denying `aws-external-anthropic:Create*`, `Update*` and `Delete*` stops three of the four write routes, since no such pattern matches `RotateWebhookSecret`. The role could still regenerate a signing secret. The deny that covers every write route under `/v1/webhooks` names `CreateWebhook`, `UpdateWebhook`, `DeleteWebhook` and `RotateWebhookSecret`.